Right after an Owner edits the company's list of approved network addresses, a developer at a solar-installation firm asks Claude for tomorrow's crew schedule. The tool call succeeds, and he is ready to mark the edit as tested.

The success proves little yet. For an MCP tunnel in Claude Enterprise, Anthropic checks the egress address (the address that traffic leaves from) against the Claude IP allowlist at two moments: when setup runs and when a tunnel client connects. A tunnel client that was already connected during the edit feels the change only at its next connection, which happens within 24 hours. If the edit dropped the stack's address by mistake, the tunnel client logs `HTTP 403 Forbidden` at that point. He should compare the cluster's egress address with the edited allowlist now and watch the logs through the next connection.